**Advisor tool: executor and advisor roles**

The advisor tool pairs two models in the Claude API. The executor is the faster model, and the advisor is the higher-intelligence model. With the tool available, the executor can consult the advisor mid-generation, that is, while it is still producing its output. The advisor tool is a server tool, so it runs on Anthropic's infrastructure and needs no handler code in your application.